**`mouse_move` in the computer toolset**

`mouse_move` is an action in the computer toolset of the Claude API's beta Messages reference, and its input type is `BetaComputerMouseMoveInput`. It moves the cursor to a specified (x, y) pixel coordinate. The action's description restricts when it should be chosen: "Use this ONLY to hover without clicking; otherwise use a click action directly." A click at some location therefore goes through a click action such as `left_click`.

```json
{
  "type": "tool_use",
  "id": "call_1",
  "input": { "coordinate": [300, 120] },
  "name": "mouse_move",
  "toolset_name": "computer"
}
```